**Translating request settings between SDK languages**

A team porting a Claude Opus 5.6 service from PHP to Go has to rename two settings: the one that controls how much the model thinks and the one that caps output tokens. In Go, and likewise in C#, each word is capitalized, giving `OutputConfig.Effort` and `MaxTokens`. The PHP code being replaced used a lowercase first letter, as Java does: `outputConfig.effort` and `maxTokens`. All of them correspond to the Claude API's `output_config.effort` and `max_tokens`.